**Q: I like knowing what's going on under the hood. Once Claude has written my app with Floot, what tools are there for looking at it, putting it out there and checking how things went?**

The Floot plugin for Claude lists seven tools in that area. For the preview, there are `get_preview_url` and `navigate_preview`. For publishing, the list has `publish_app` and `get_publish_status`. The last three are `get_job_status`, `get_logs` and `cancel_request`. The preview and publishing names line up with the workflow in Floot's Claude marketplace listing, which says a live preview updates while Claude works and you publish when the app looks right. Floot is a plugin for building and hosting websites and mobile apps using your own Claude subscription.